**Q: Faster onboarding only helps the newcomers, doesn't it? Did anyone at Money Forward say existing staff gained anything from onboarding with Claude Code?**

Existing staff gained too, according to Aaron Li, a Staff Engineer at the Japanese financial software company Money Forward. In Anthropic's case study, Li said: "Claude Code's agentic capability transformed onboarding from frustration to enjoyment. What used to take a week now takes a day." That is the newcomers' side. For the rest of the team, Li added: "And we've saved countless hours for existing team members who used to get pulled away from their other work to help someone get their environment running." Li called the difference profound from a developer experience perspective.